**`/effort`, `/fast`, and `/model` in the dispatch input (Claude Code v2.1.299)**

`/effort` and `/fast` became usable in agent view's dispatch input in Claude Code v2.1.299. Agent view (research preview, opened with `claude agents`) manages background sessions, and its dispatch input is where you type tasks for new ones. Typed there, `/effort` set the effort level and `/fast` set fast mode for the sessions you dispatched next. The release also covered bare commands: `/model`, `/effort`, or `/fast` entered with no value opened a picker.